A cost dashboard for a crop-forecasting service groups bucket usage by top-level folder. Its developer hard-coded `slab/`, `media/` and a few others, then spotted `safeguards-data/slab/` in the policies and wondered if it was a mistake.

It is intended. In an Amazon S3 bucket used for customer-owned storage, a feature of Enterprise Frontier Safeguards (EFS, in beta), five of Anthropic's seven IAM roles have their permissions repeated under `safeguards-data/`. Those five are `ingest`, `read`, `maintenance`, `media-erasure` and `verify`. Since `ingest` writes under `slab/`, for example, its permission extends to `safeguards-data/slab/` too.

The bucket's lifecycle rules and its bucket policy cover the prefixes under `safeguards-data/` as well. The developer should add that path to the dashboard and leave the policies unedited, because Anthropic's checks fail on changes to them.